A developer can hit a 400 error on Claude Sonnet 5.6 without knowingly editing any message. One overlooked cause is a cleanup step that filters out blank content before the history is resent. Dropping an item can make the earlier part of the conversation differ from what preceded a thinking block sent back to the Messages API, and by default that mismatch returns the "bound to a different conversation" error. The fix is to keep empty thinking blocks in the history.